A freight company's dispatch assistant runs on Claude Sonnet 5.5, and two smaller internal tools use other Claude models. The engineering lead, Tomás, must plan next year's work and needs to know how long each model will stay available. He keeps a handwritten list of dates collected from old announcements and no longer trusts it.

The "Model deprecations" page on Claude Platform replaces that list. It gives the lifecycle status and retirement commitments for every Claude model, so one visit to https://platform.claude.com/docs/en/about-claude/model-deprecations covers all three of his systems.

For the dispatch assistant, Claude Sonnet 5.5 has the status Active (legacy). It was released on September 28, 2026, and its retirement comes not sooner than September 28, 2027. The model is still available, though Anthropic suggests considering a migration to Claude Sonnet 5.6, the current Sonnet model. Tomás checks his other two models on the same page.